**Before removing tags in bulk, ask the owner**

Removing a tag from many projects at once can erase a value that the organization insists on for new projects. With the project tag scopes, a Claude Admin API key has the power to do exactly that, and no response from the beta project tag endpoints marks which tag keys are mandatory. The requirement is set outside the API: an organization owner makes a tag key required on newly created projects from the claude.ai tags page at https://claude.ai/admin-settings/tags.